**Callers are not asked to add a beta API's header value**

Someone calling a beta API method through one of Anthropic's Claude SDKs gets the value for that API included by default, alongside whatever betas the caller passed. Hand-written helpers follow suit: when a helper depends on a beta, it supplies the value itself in place of requiring the caller to do so. The combined list goes out in the `anthropic-beta` header.